Marketers, designers, developers, and agents who build, manage, and optimize digital experiences and high-performing websites are the intended users of a platform that provides built-in tools for each of those groups. The Claude Marketplace carries it under the label "Agentic Web Marketing Platform" and marks it as powered by Claude. That platform is Webflow.